With a free weekend ahead, Lucía, a freelance mobile app developer, is tempted to skip the basics and jump straight to material on building complex prompts. She asks herself whether anything should come first.

For Anthropic's "Real world prompting" course, in the GitHub repository anthropics/courses, the answer is yes. Anthropic strongly recommends that anyone who has not yet gone through its "Prompt engineering interactive tutorial" do so before continuing. The reason it gives is that the tutorial provides an in-depth exploration of various prompting techniques with hands-on exercises. "Real world prompting" then teaches how to incorporate key techniques into complex prompts. Lucía finds the tutorial in the same repository at `prompt_engineering_interactive_tutorial/README.md`, completes it, and only afterwards opens the "Real world prompting" course.